**Content blocks as a union type in the Anthropic C# SDK**

A reply from the Claude API is a list of content blocks, and one list can hold blocks of several kinds. The official Anthropic C# SDK, added to a .NET project with `dotnet add package Anthropic`, represents each entry as a `ContentBlock`. This type is a union wrapper: it holds one variant object, such as a `TextBlock` or a `ThinkingBlock`, and the code has to reach that variant before reading its fields.

The request itself is a `MessageCreateParams` from `Anthropic.Models.Messages`, carrying a model, a token limit and the messages. It is passed to `client.Messages.Create`:

```csharp
using Anthropic;
using Anthropic.Models.Messages;

AnthropicClient client = new();

var parameters = new MessageCreateParams
{
    Model = "claude-opus-5-6",
    MaxTokens = 16000,
    Messages = [new UserMessageParam { Content = "What is the capital of France?" }]
};
var response = await client.Messages.Create(parameters);

foreach (var text in response.Content.Select(b => b.Value).OfType<TextBlock>())
{
    Console.WriteLine(text.Text);
}
```

The loop shows the first of two idioms for narrowing the union. `.Value` unwraps each block to its variant, and `OfType<TextBlock>()` keeps only the text. Replacing the type argument, as in `.OfType<ThinkingBlock>()`, collects the model's thinking blocks in the same way.

The second idiom tests one block at a time. `block.TryPickText(out TextBlock? text)` exposes `text.Text`, and `block.TryPickThinking(out ThinkingBlock? t)` exposes `t.Thinking`. Thinking blocks come before the `TextBlock` in `Content`, so a loop over the list meets the reasoning first and the answer afterwards.

Unwrapping a thinking block does not guarantee readable text. On Fable 5/5.1/5.2, Mythos 5/5.1/5.2, Opus 4.7+ and Sonnet 5+, the thinking display defaults to omitted and the thinking text is empty. A request opts in by setting `Display = Display.Summarized` on `ThinkingConfigAdaptive`, which the example above does not do.